**The field is named `subject_prefix`, so I was going to enter only the first part of our Idira SPIFFE ID. How much should go in there?**

Enter the whole ID. A Workload Identity Federation rule decides which workloads get Claude API access, and matching the full SPIFFE ID that Idira Secure Workload Access (SWA) assigns limits that access to the workload you intend. For a Kubernetes workload on the default template, the rule's `match` looks like this:

```json
"match": {
  "subject_prefix": "spiffe://prod.example.com/k8s-nodegroup/ns/my-namespace/sa/my-service-account",
  "audience": "https://api.anthropic.com"
}
```

Use `*` in `subject_prefix` only if part of the SPIFFE ID changes. When the ID is stable, leave the wildcard out.